A developer who has been handed a Compliance Access Key or an Admin API key puts it in the `x-api-key` header and addresses the call to `https://api.anthropic.com`. The call also needs an `anthropic-version` header, which goes on every request regardless of endpoint. Here the two headers appear as cURL flags:

```bash
-H "x-api-key: $ANTHROPIC_COMPLIANCE_ACCESS_KEY" \
-H "anthropic-version: 2026-10-21"
```

A URL path that begins with `/v1/compliance/` then selects an endpoint of the Compliance API, since all of its endpoints live under `/v1/compliance/*`.